On Windows, picking an export zip straight from a network path like `\\server\share` can make a Claude Desktop on third-party (3P) import fail. Two locations work around this: a local folder on the new device, or a mapped network drive like `Z:\`. Where no such network path was involved, the remedy is a fresh copy of the file from the old device, or another export. The message behind all of these cases reads **Couldn’t read that file. Choose a different zip.**